Anyone who wants completed code for the stubbed files of the SEC agents workshop can find it in `solutions/`. The stubs themselves, marked with numbered `TODO(workshop-N)` labels on `main`, cover the dispatch handler, the outcome kickoff, the memory mount, the agent definitions and the chat round-trip that sends a message and streams the reply. Participants write these parts while following the acts in `WORKSHOP.md`, which is the full walkthrough of The Research Desk, a Claude Managed Agents workshop in anthropics/cwc-workshops.